**The Binder Gauntlet sample run seemed harmless enough, but I figure that once we use our own target, even the transcript and logs could hold confidential material. Is that fair?**

That is fair, and the Binder Gauntlet guide in Anthropic's anthropics/life-sciences repository says the same. On the first run nothing is sensitive, because the sample target is public and the designs are new sequences that belong to you. On your own targets, the target identity, the site and the designed sequences may all be confidential to your programme. The guide advises keeping the work volume, the image registry and the outputs where such material is allowed, and it reminds you that the transcript and the job logs contain this material too.